An operations engineer whose company requires Atlassian tokens with scopes is staring at a blank form. He has the token and the email of Claude's dedicated account but needs to know what goes in each box.

He is filling in a Claude Tag custom connector for the Atlassian gateway, added inside a new bundle. He enters a **Name** and chooses the **Basic** credential type. The dedicated account's email is the **Username**, the API token is the **Password**, and `api.atlassian.com` goes under **Allowed websites**. Under **Path prefixes** he adds both of these, with the same cloud ID in each, in lowercase:

```text
/ex/jira/<cloud-id>/
/ex/confluence/<cloud-id>/
```

The cloud ID chooses which Atlassian site a gateway request reaches, and he finds it at `https://<your-site>.atlassian.net/_edge/tenant_info`. Clicking **Connect** saves the connector.